An analytics team lets Claude run reports against an internal data-warehouse server, and some calls take two or three minutes. The developer worries about calls still open when the pods are replaced during a Helm upgrade, and has been scheduling upgrades for the middle of the night.

The Helm chart for the MCP tunnel stack in Claude Enterprise has a value for this. `gateway.drainSeconds` sets how long a stopping tunnel client, the stack component that holds the tunnel connection, gives open calls to end. The default is 60 seconds and the maximum is 300.

For three-minute reports, the developer can raise the value under the existing `gateway` key in `values.yaml`, without repeating that key, and then apply the change:

```yaml
gateway:
  drainSeconds: 240
```

Calls longer than five minutes can't be fully covered, because 300 seconds is the ceiling.